**How to use Claude Code worktree isolation with an SVN repository**

Claude Code normally builds an isolated working copy with `git worktree`. A WorktreeCreate hook takes over that job, which opens worktree isolation to other version control systems such as SVN, Perforce, or Mercurial.

1. Add the hook under `hooks.WorktreeCreate`, substituting your own repository URL:

```json
{
  "hooks": {
    "WorktreeCreate": [
      {
        "hooks": [
          {
            "type": "command",
            "command": "bash -c 'NAME=$(jq -r .name); DIR=\"$HOME/.claude/worktrees/$NAME\"; svn checkout https://svn.example.com/repo/trunk \"$DIR\" >&2 && echo \"$DIR\"'"
          }
        ]
      }
    ]
  }
}
```

2. Check how the command works. `jq` reads `name` from the JSON on stdin. That field is a slug identifying the new worktree, either chosen by the user, like `feature-auth`, or generated automatically, like `bold-oak-a3f2`. The checkout's output goes to stderr through `>&2`, and the closing `echo` prints the directory path that Claude Code uses.

3. Copy local configuration yourself. With the default behavior replaced, the CLI doesn't process `.worktreeinclude`, so files such as `.env` have to be copied into the new directory by the hook script.

4. Start a session with `claude --worktree` to trigger the hook. It also runs when Claude uses the `EnterWorktree` tool, when a subagent sets `isolation: "worktree"`, when a workflow runs an agent in its own worktree, when a background session is isolated in one, and when `claude remote-control` in `worktree` mode starts a session in one.